**Inheriting a warehouse planner with a reasoning allowance**

An engineer takes over a warehouse scheduling service built on the Claude API. The previous owner's notes mention an allowance for how much Claude may reason, and the engineer wants to change that allowance and possibly the model.

The feature with budget rules on Claude Platform is extended thinking. It has its own rules in five areas: budgets, model support, interleaving, turn structure, and caching. Rules learned for thinking in general should not be assumed to cover these.

Each planned edit maps to one of those areas. A new allowance has to satisfy the extended thinking budget rules. A new model has to be among those that support extended thinking. The service's conversation handling should match the interleaving behavior and turn structure of extended thinking, and any caching in the scheduler should be checked against its caching behavior.